An endpoint administrator at a logistics company pushed a slim device-management profile that covers only how Claude's desktop app behaves, and he included the proxy address in it. Afterward, some values that had been coming from users or from the server seemed to stop having an effect.

This is expected in Claude Desktop on 3P, the third-party deployment. The rule applies when `egressProxyUrl` (one HTTP proxy) or `egressProxyPacUrl` (the URL of a proxy auto-config file) is set in an MDM profile made up only of app-behavior keys. In that case the app ignores user or server values that could undo the proxy key.

Sending those values again from the server or re-entering them as a user will not bring them back. Any such value that the organization relies on has to be set in MDM.